Having just connected Claude Code to her company's CockroachDB cluster, a software architect named Ingrid stares at an empty prompt. She has an unfamiliar database, a slow query, a new table design and an expansion abroad on her plate, and she is unsure how to phrase her requests.

The marketplace listing for the CockroachDB plugin for Claude Code offers sample prompts in plain English that she can copy. For the unfamiliar database there is "List all tables in my database and describe their schemas". The slow query suits "Analyze the EXPLAIN plan for this slow query and suggest indexes". Her table design can go through "Review my schema for write hotspot risks", and the expansion matches "Help me plan a multi-region deployment for this cluster". The listing presents these as prompts to try after installing the plugin and setting the connection environment variables.